The inventory-planner skill in Anthropic's small-business plugin forbids Claude to invent three figures: a velocity (units sold per day), a lead time or a stockout date. When an item has too little sales history to support those numbers, the skill has Claude report that item by its SKU. The gap in the data is named openly and is not smoothed over.